City council agendas sit on sprawling pages, and a local newsroom's tracker on `claude-mythos-5-1` photographs each one just to locate the link for the next meeting.

The browser use tool (`browser_toolset_20260801`) on the Claude API offers a leaner observation: reading the accessibility tree, the page's structured list of elements, before taking a screenshot. On a typical page, a tree read often costs fewer input tokens than a screenshot and gives Claude references like `ref_2` that it can act on immediately. On large pages, `read_page` returns a focused subtree when its input has a filter:

```json
{ "filter": "interactive" }
```

Passing a container's reference does so as well:

```json
{ "ref": "ref_2" }
```

Screenshots remain the right choice when visual layout, images or rendering state matter, such as checking whether an embedded zoning map has loaded.